The customer-linked workspace in Enterprise Frontier Safeguards (EFS) carries one customer's Claude traffic when that customer holds the bucket. The platform, the business serving the customer, links the workspace to that customer alone and attaches the customer's bucket and any key to it. One limit applies afterward: once the workspace has used the bucket, the platform can't delete its storage destination.